Tomás edits his Claude Code extension many times an afternoon. After each change he launches a full session just to see whether he broke the configuration file, then quits again. He wants a quicker check.

The `claude plugin validate` command does this from the shell. Given the directory of a Claude Code mod, it checks what Claude Code reads from the mod's files, and it needs no session:

```bash
claude plugin validate ./first-mod
```

The command catches two kinds of problem: a bad manifest, and a module that Claude Code can't read. Tomás replaces `./first-mod` with his own mod's directory and runs it after each edit. This matters because Claude Code skips a mod whose module fails and carries on with the session, so launching a session can hide the very mistake he is looking for.